Claude Platform on AWS serves the beta organization endpoint Delete External Key at `aws-external-anthropic.$AWS_REGION.api.aws`. The request is signed with AWS SigV4 using an access key ID, secret access key and session token, and it also sends an `anthropic-workspace-id` header. Deletion is rejected if any workspace still references the external key config.

```bash
curl https://aws-external-anthropic.$AWS_REGION.api.aws/v1/organizations/external_keys/$EXTERNAL_KEY_ID \
    -X DELETE \
    -H 'anthropic-version: 2026-10-21' \
    --aws-sigv4 "aws:amz:$AWS_REGION:aws-external-anthropic" \
    --user "$AWS_ACCESS_KEY_ID:$AWS_SECRET_ACCESS_KEY" \
    -H "x-amz-security-token: $AWS_SESSION_TOKEN" \
    -H "anthropic-workspace-id: $ANTHROPIC_AWS_WORKSPACE_ID"
```